The lifecycle record of Claude Fable 5, an Anthropic model on Claude Platform, consists of a status and two dates. The status reads "Active (legacy)", which means that requests to the model (`claude-fable-5` on the Claude API) still work although Claude Fable 5.2 is now the current Fable model. The release date was June 9, 2026. Retirement is stated as a lower bound, not sooner than June 9, 2027, exactly one year after release.